**Worked example: sourcing industrial services companies in Texas**

The `deal-sourcing` skill in the private-equity plugin of Anthropic's anthropics/financial-services repository includes a sample request: "Find me founder-owned industrial services companies in Texas doing $10-50M revenue". The request can be followed through the skill's three steps, Discover Companies, CRM Check and Draft Founder Outreach.

*Discover Companies.* The request names a sector (industrial services) and three of the skill's deal parameters: ownership type (founder-owned, as opposed to PE-backed or corporate carve-out), geography (Texas) and revenue range ($10-50M). It leaves out the other two, EBITDA range and growth profile. In the example, the assistant searches the web and presents 5-8 companies. The skill wants each entry to give name, description, estimated revenue or size, location, founder/CEO name, website and why the company fits the thesis, and it holds that 5 well-researched targets beat 20 generic ones.

*CRM Check.* For each company, the assistant checks Gmail and Slack for prior contact. Every target gets one of three labels: "New" when there has been no prior contact, "Existing" when prior correspondence turns up (which is then summarized), or "Previously Passed" when there is evidence of a prior pass.

*Draft Founder Outreach.* In the example, personalized emails are drafted for the companies marked "New", and the drafts are presented for review before sending.

The skill's standing rules apply throughout. The user always sees the shortlist before any drafting begins, nothing is sent without explicit approval, and an unclear firm intro or unclear investment criteria mean that Claude is to ask before it drafts.